Filling out a template for a 3-statement financial model has a dedicated command in Anthropic's Claude for Financial Services repository (`anthropics/financial-services`). The instruction that Claude receives reads: "Load the `3-statement-model` skill and populate a 3-statement financial model". That text sits in the file `commands/3-statement-model.md` inside the financial-analysis plugin, one of the repository's vertical plugins, which bundle skills, slash commands and data connectors by financial-services vertical. The command is described as "Fill out a 3-statement financial model template", and its file shares the name `3-statement-model` with the skill that it loads.